Interactive content, controlled by `mcpAppWidgetsEnabled` and off by default, was added for third-party (3P) deployments in Claude Desktop v20.10192.0 (2026-12-29). With it on, Claude could answer with a chart, quiz, or other card. It could also answer with pictures if web search used Brave, which required allowing `imgs.search.brave.com`. OpenTelemetry data left the cards out. Widgets from connectors showed whether the setting was on or off.